**`ready_idle_sessions` stuck at 0 on our Claude Code runners. Why?**

One cause is a wrapper script that rebuilds the environment of the child, the Claude Code process it launches. In a Claude Code self-hosted environment, a public beta feature for Team and Enterprise plans, the runner sets `CLAUDE_RUNNER_REPORT_READY_IDLE` to `1`. That setting makes the child report when the session has loaded and has nothing to run. When a wrapper constructs a new environment and leaves the variable out, the `ready_idle_sessions` metric stays at `0`, so copy it across. Check versions as well: the runner and the child both need Claude Code v2.1.337 or later. Ending the wrapper with `exec "$CLAUDE_RUNNER_CLAUDE_BIN" "$@"` passes the variable along automatically.